**Opting the tool runner out of threading**

Developers who never asked for message threads, a Claude API beta, still get one from the SDK's beta tool runner, because threading is its default. Opting out takes one setting at creation. Go sets it to true in `BetaToolRunnerParams{DisableThread: true}`, and the others set a flag to false. Java writes `ToolRunnerCreateParams.builder().thread(false)`, C# writes `ToolRunner(parameters, tools, thread: false)`, TypeScript `toolRunner({ ..., thread: false })`, PHP `toolRunner(..., thread: false)`, Ruby `tool_runner(..., thread: false)` and Python `tool_runner(..., thread=False)`.